**How do I know my grader isn't just broken? I built an eval for my Claude app and have no idea whether to trust the scores.**

Test the pipeline at both extremes using an oracle and a null. The oracle is something that should pass: the reference answers themselves, or an input that must pass. The null is something that should fail, such as empty output or one constant answer for every case. Send each through the whole runner-plus-grader, end to end, and not through the grading function alone. A correctly wired eval scores the oracle at about 100% and the null at about 0%. If the reference answers score well below 100%, or a constant answer earns substantial credit, fix the wiring before paying for a full run against Claude.